**Cox Automotive's Path to Generative AI, Stage by Stage**

Anthropic's case study of Cox Automotive, an automotive services and technology provider, outlines the following progression. Only the first stage is given a time span.

**Stage 1: Centralizing data (the decade before the case study).** The company's data teams started out siloed, with vehicle valuations as their primary focus. They shifted to building one centralized, governed data platform that powers AI applications across every Cox Automotive solution.

**Stage 2: Testing providers (early in generative AI exploration).** The team set up a sandbox environment and methodically evaluated major large language model providers through direct API testing. Latency, cost and accuracy were the three critical metrics, and Claude stood out for strong performance across them.

**Stage 3: Matching models to tasks.** With a family of models available, Cox Automotive could assign work by its demands. Claude 3.5 Haiku was the option for high-volume scenarios needing rapid responses. Claude 3.5 Sonnet was the option for complex tasks needing deeper comprehension, such as analyzing the internal data catalog and writing detailed table and column descriptions for datasets. The choice let the company balance performance against cost.

**Stage 4: Prototyping and expanding (ongoing at the time of the case study).** Chief Data Officer Ben Flusberg described the working method: "Driving value for our customers and for consumers is our North Star. We seek ways to improve processes using data and AI, and then we prove it out through rapid prototyping." The case study says this focused experimentation lets the company move from successful pilots to broader implementations.